**Q: An admin changed some of our Claude Desktop and computer use settings. Where does that show up in the Compliance API?**

Query the activity feed with `GET /v1/compliance/activities` and look for `ClaudeOrganizationSettingsUpdated` activities. Each one has an `updates` array, and changes to the organization's Claude Desktop and computer use settings appear as entries in that array. An entry has a `type` that names the setting, a `previous_value` from before the change and a `current_value` from after it:

```json
{
  "type": "claude_computer_use_enabled",
  "current_value": true,
  "previous_value": false
}
```

The kind of value depends on the `type`. Many settings use booleans, the computer use app lists use numbers, the app list mode uses a string, and the Claude Desktop folder lists use an object.